**I'm new to this and building my first request to download a chat file from the Claude Compliance API. Which headers does that call take, and is `x-api-key` mandatory?**

The "Download file content" endpoint, `GET /v1/compliance/apps/chats/files/{claude_file_id}/content`, lists two headers. The first, `anthropic-version`, is a string. The second, `x-api-key`, is also a string but is optional. A request can leave `x-api-key` out and send a Compliance API key as a bearer token in the `Authorization` header, as this curl call does:

```bash
curl https://api.anthropic.com/v1/compliance/apps/chats/files/$CLAUDE_FILE_ID/content \
    -H 'anthropic-version: 2026-10-21' \
    -H "Authorization: Bearer $ANTHROPIC_COMPLIANCE_API_KEY"
```